**New credentials or a new Google token**

Suppose the IT team has issued a fresh token, key, or URL for the Claude for M365 add-ins and a bootstrap endpoint can't apply it automatically. Or suppose a user on Vertex AI with Google sign-in and `gcp_base_url` keeps getting 401 errors although the gateway's policy allows them, so a new Google token is worth obtaining. In both situations the remedy is to log out and sign in again, at the cost of the user's saved Outlook conversations, which get deleted.